`web_fetch_requests` sits under `server_tool_use` in the `usage` object of a Claude Messages API response and gives the number of web fetches made. The same `usage` object holds `input_tokens` and `output_tokens`, so fetch count and token counts are read from one place. This example shows a response in which the web fetch tool retrieved a single article:

```json
{
  "usage": {
    "input_tokens": 25039,
    "output_tokens": 931,
    "server_tool_use": {
      "web_fetch_requests": 1
    }
  }
}
```